A network troubleshooting copilot normally sends small requests, but in one long session every request has become large again, and a backup model keeps replying.

The copilot uses the SDK thread helper for message threads (beta) with server-side fallback on the Claude API, configured through `fallbacks`. The API stores no turn that a fallback model writes. So for as long as the fallback model keeps answering, the helper sends the full conversation in a new create request every turn. It returns to continue requests, which carry only new messages, after a response from the requested model.

The developer can instead move the session to the fallback model. She starts a new thread from the helper's params (`thread.params` in Python), sets `model` to the model named in the `fallback_message` entry of `usage.iterations`, leaves `fallbacks` out, and uses parameters that model accepts. The API stores that thread at once.